**Q: Our Claude Enterprise primary owner's phone was stolen. The Admin API sign-out returns 400. Can another owner do it from the Members page?**

They can't. The beta endpoint `POST /v1/organizations/users/{user_id}/sign_out` rejects the organization's primary owner with a 400 and the error code `cannot_sign_out_primary_owner`. The same restriction applies to the **Sign out everywhere** action on the Members page of claude.ai organization settings: nobody in your organization can sign the primary owner out.

The primary owner has to do it personally, by signing out their own sessions from their account settings in claude.ai. If you script sign-outs across many members, handle this error code, since sending the same request again won't succeed.